`platform.claude.com` hosts the trace view for each Claude Managed Agents session, at `https://platform.claude.com/workspaces/default/agents/sessions/{session.id}`. The placeholder at the end is filled with the session's ID. The word `default` is right when the API key is in the Default workspace; for a key in any other workspace, the workspace ID goes there. In Python:

```python
print(f"Trace: https://platform.claude.com/workspaces/default/agents/sessions/{session.id}")
```